`order_by=created_at` is the default ordering of the Compliance API remote session list, `GET /v1/compliance/apps/sessions/remote`, for Claude Enterprise organizations. It sorts in reverse chronological order, so the newest session comes first. The `limit` parameter caps each response, with a default of 100 results and a maximum of 500. Further results are reached with tokens: the `next_page` value from one response goes into the `page` query parameter of the next request, and a `null` `next_page` marks the end.